Tracking packages across carriers, not only with a single one, is possible inside Claude through a shipping plugin in the Claude marketplace. Address work is covered by the same tool, which both validates an address and standardizes it. The plugin whose listing describes this address validation, address standardization and cross-carrier tracking is Shippo.